# Runbook: moving Claude Code runner VMs under the Agent Proxy egress rule

This runbook switches Claude Code self-hosted runners on Linux VMs to the egress rule, which limits what runners reach once they use the self-hosted Agent Proxy (public beta).

**Prepare.** To test first, use a separate test environment with its own key and proxy. Update every copy of a proxy that was already running, then the Claude Code your runners start with. Unless existing runners must register directly, trial one runner: apply the rule by its own tag or account before it starts, give it the proxy's address and hosts entry, and confirm it passes the `/healthz` check.

**Switch, in order:**

1. Stop the orchestrator, so no more runners start.
2. On each VM, run `sudo systemctl disable --now <runner-unit>`, and stop runners your `spawn-runner` hook started. This interrupts their sessions. Cover every runner and orchestrator lacking the proxy's address, because any runner in the environment can take a session.
3. Apply the rule by the runners' tag or account before any selected runner starts. `sudo nft list table inet claude_runner` should show it loaded with the proxy's address.
4. Start replacements from the new unit, only under the rule, each with the proxy's address and hosts entry. For on-demand runners, restart the orchestrator with the proxy's address.
5. From a Slack channel (set its environment first) or claude.ai/code, run a test session of each kind you serve that the Claude Tag bundle applies to. One request needing a bundle credential must succeed.
6. Check the runner's tokens, unless it registers directly. Check the rule from a throwaway runner, including the outside firewall and inbound checks. Finally, confirm the rule selects the tag, account or labels of a runner your hook or fleet started.